An active ADVANCE, PRIME, MAX or ELITE plan is the account requirement for using one of the Claude marketplace's connectors for Indonesian stock market data. Those four plan names refer to plans on an Invezgo account, and the connector in question is Invezgo's. Sign-in to the connector is done with OAuth.